Claude Code uses a commit as the version of a git-sourced plugin. That applies to plugins kept in a repository of their own and to plugins that sit within a git-hosted marketplace, meaning a plugin catalog kept in git. If Claude Code can't read that commit, `claude plugin list` can show the plugin with the line `Version: unknown`, so an unreadable commit is one possible cause to check when you see it.